Repeated preferences tend to surface after several rounds of visual work with Claude: bolder colors, denser information, a particular typographic style. Those preferences can be recorded where Claude's packaged design instructions live, along with additional quality gates and screenshots of admired work that serve as reference examples. The place to record them is the skill file of the user's Claude Skill, which grows more personalized as these updates accumulate.